A flight deals newsletter's ops developer wants a small speech-bubble icon beside each security sign-off event that came with a written explanation, and cannot find a field to drive it.

No such field exists. On Claude Platform, the Compliance API's Activity Feed logs changes to attestations on the Security posture page as `org_security_control_attestation_updated` activities, and these contain neither the comment saved with an attestation nor any mark that one exists. The icon cannot be built from the feed.

Comment edits leave only an indirect trace. Changing a comment takes a new save, which the feed records like any other save with the same value: `action` is `renewed`, with `status` equal to `previous_status`. On or before October 23, 2026 (UTC), such a save can appear as `changed` instead. Nothing in the activity separates a comment edit from a plain re-save.